`query()` in the Claude Agent SDK should not be relied on for multi-tenant isolation with its default options. Some inputs are read regardless of `settingSources` (`setting_sources` in Python), so an SDK process can pick up host-level configuration and per-directory memory. For a multi-tenant deployment, run each tenant in its own filesystem, set `settingSources: []`, and set `CLAUDE_CODE_DISABLE_AUTO_MEMORY=1` in `env`. Server-managed settings are fetched when the process authenticates with an organization credential, and filesystem isolation does not remove them.